**Q: Claude via AWS AI Factories uses Bedrock, so prompts still travel out to an AWS Region for inference, correct?**

A: No. In Claude via AWS AI Factories, Claude is served through Amazon Bedrock, but it is served through Bedrock inside the AWS AI Factory, which is the dedicated deployment that AWS builds and operates in the customer's own data center. Inference, the step where the model processes a prompt and produces a response, runs entirely on AI infrastructure in that data center. Anthropic states the consequence plainly: inputs and outputs stay on premises. The prompts a customer sends to Claude and the outputs Claude returns remain in the customer's own environment.